Farah handles finance operations at an engineering firm on a Claude Enterprise plan. She keeps a spreadsheet where she guesses, from each project's name, whether its activity counts as coding work or chat work. Half the names are ambiguous, and private projects show no name at all.

The Claude API's Get Project Usage endpoint (`GET /v1/organizations/analytics/projects`) can replace that guesswork. Each row may carry a `product` field naming the product that the project's usage bills under. The value is set when the project is created and applies for the project's whole life, so a project does not move from one product to another between reports. The field is optional and is left out when the product is not known. The endpoint covers projects in the new projects experience and needs an API key with the `read:analytics` scope.